A data analyst's Ruby research agent has a cap on how many rounds it may run, and she logs every message it produces. She plans to start condensing long conversations. She wonders whether the summary needs a special callback and whether it uses up one of her rounds.

Neither is the case in the Anthropic Ruby SDK's beta tool runner. With `betas: ["compact-2026-09-04"]`, `#compact_before_next_turn` schedules a compaction, which replaces the messages with a summary. The compaction response arrives like any other message: `#each_message` and `#each_streaming` yield it, and `#next_message` returns it. It does not count towards `max_iterations`.

Her existing block sees it and can recognize it by its stop reason:

```ruby
runner.each_message do |message|
  puts "history compacted" if message.stop_reason == :compaction
  runner.compact_before_next_turn if message.usage.input_tokens > 100_000
end
```